**Where Claude Code writes transcripts, history and logs**

Transcripts, prompt history, file snapshots, caches, and logs accumulate while you use Claude Code. You don't author these files, because Claude Code produces them itself during your work. They share a directory with your global configuration, including personal skills, subagents, and settings, so someone looking for a transcript or a log should check `~/.claude` in the home directory.